**I migrated my personal Claude account to our Team org, and an artifact preview in an old chat says I no longer have access. Did I lose it?**

Not necessarily. Artifacts from your Artifacts tab move to a Team or Enterprise organization as long as artifacts are available to you there. They arrive as private copies under new links, which is why old links, and previews in moved chats, may report that you've lost access. The private copy under the new link is the one that's yours now. Some artifacts really are left behind, though: Claude Data artifacts, other artifacts that store data, and a few other kinds don't move.